**I set the permission policy to `auto` on my managed agent's toolset so it would never prompt. Why am I still getting `"evaluated_permission": "ask"`?**

The `auto` policy can still pause a call. In Claude Managed Agents (beta header `managed-agents-2026-04-01`), a tool call is marked `"evaluated_permission": "ask"` in two situations: its permission policy is `always_ask`, or its policy is `auto` and no determination was reached. Your setting, for example

```json
"default_config": { "permission_policy": { "type": "auto" } }
```

falls under the second case. An `ask` value means the call is paused until your client replies, so a client using `auto` needs confirmation handling just as an `always_ask` client does. Reply by POSTing a `user.tool_confirmation` event with `allow` or `deny` to `/v1/sessions/$SESSION_ID/events`.